**Q: I typed `/cost` in Claude Code out of habit, and a teammate said I should be using `/usage`. Am I missing information by using the wrong one?**

You aren't missing anything. In Claude Code, `/cost` is an alias for `/usage`, meaning both names run one and the same command. Keep whichever your fingers prefer. As with every Claude Code command, it is recognized only at the start of your message, so type it first and not in the middle of a sentence. `/usage` is also among the commands that Claude Code runs immediately while Claude is responding, without interrupting the response in progress.